The request log of a real-estate listing writer has two odd columns: the reason each reply ended is always null, and output size always looks tiny. The logger reads all of its metadata from the first event of Claude's streamed response.

A Claude Messages API stream splits that metadata across two events. The message in `message_start` has `stop_reason: null` and includes `usage.input_tokens`. The final `stop_reason`, such as `end_turn`, comes later in the `delta` of a `message_delta` event, together with `usage.output_tokens`.

```sse
event: message_start
data: {"type": "message_start", "message": {"id": "msg_1nZdL29xx5MUA1yADyHTEsnR8uuvGzszyY", "type": "message", "role": "assistant", "content": [], "model": "claude-opus-5-6", "stop_reason": null, "stop_sequence": null, "usage": {"input_tokens": 25, "output_tokens": 1}}}

event: message_delta
data: {"type": "message_delta", "delta": {"stop_reason": "end_turn", "stop_sequence":null}, "usage": {"output_tokens": 15}}
```

For this Claude Opus 5.6 stream, the log should record 25 input tokens, 15 output tokens and `end_turn`. The `message_delta` counts are cumulative, so they replace earlier values.